During a rehearsal for a client presentation, a solutions consultant creates a task in the email agent demo (anthropics/claude-agent-sdk-demos repository), but the board on screen stays frozen instead of changing live.

Live changes in the demo's UI State and Components System travel from the backend to the React frontend over WebSocket, so the troubleshooting follows that path. She first makes sure that the WebSocket connection is active. Next she opens the browser console and looks for WebSocket errors. Last, she verifies that `UIStateManager` is initialized in `server.ts`. `UIStateManager` is the backend piece that handles template discovery, hot reload and database operations for UI state. With everything in order, the server sends a message of type `ui_state_update`, carrying `stateId` and `data`, when state is updated.